**Where do I find a helpline? I use Claude both in the US and abroad.**

In the United States, call or text the 988 Suicide & Crisis Lifeline. In other countries, go to claude.findahelpline.com, a directory of services worldwide. ThroughLine maintains that directory, and it was one of the partners, along with Koko, in developing the crisis support guidance for Claude. You can open the directory at any time, whether or not Claude's crisis support banner is showing. For a medical emergency, an active injury, or immediate physical danger, contact emergency services instead (911 in the US and Canada, 112 in much of Europe) or go to your nearest emergency room.